**Q: How much text is too much for one box on a slide, going by the Pitch Agent's rules?**

The text density guidelines of the Pitch Agent's pitch-deck skill, found in `formatting-standards.md` in Anthropic's anthropics/financial-services repository, set two limits. A content box should hold a maximum of 6-7 bullets, adjusted based on the space available, and each bullet point should run a maximum of 2 lines. Parenthetical examples go either on the same line as the bullet or indented below it. The guidelines also say to avoid orphan words, which are single words left on a new line, by adjusting the line breaks.